Reviewing a junior colleague's pull request for a food-delivery app, a senior Swift engineer notices that the Zoom Virtual Agent chat becomes usable first and the native listeners are attached afterward. He wonders whether that order is a style preference or a real defect.

The `virtual-agent/ios` skill in the partner-built Zoom plugin, from Anthropic's knowledge-work-plugins repository, treats it as a hard guardrail: "Register scripts and handlers before web interaction."

The rule covers two things in the skill's integration model. The scripts include the `WKUserScript` that injects `window.zoomCampaignSdkConfig`, and the handlers are the message handlers for the exit, common and handoff flows. He should ask for the registration code to move earlier, so that both are set up before any interaction with the page in the `WKWebView` takes place.